**The chief of staff agent's project directory**

The chief of staff agent, published in the Claude Cookbook on September 12, 2025, is a Python project that combines Claude Agent SDK features in one directory, `chief_of_staff_agent`:

- `CLAUDE.md` provides memory, such as budgets, runway and revenue.
- `.claude/output-styles` holds output styles.
- `.claude/commands` holds custom slash commands.
- `.claude/agents` holds subagent definitions.
- `.claude/hooks` holds hook scripts, which are configured in `.claude/settings.local.json`.

The agent also uses the Bash tool to run scripts such as `hiring_impact.py`, which determines the impact of hiring new engineers.